**`agent_id` and `parent_agent_id` on Claude Code tool spans**

`agent_id` and `parent_agent_id` are attributes that Claude Code 2.1.145 added to `claude_code.tool` spans in its OTEL (OpenTelemetry) tracing output. The release paired them with a fix to trace parenting. After the fix, the spans produced by a background subagent nest under the Agent tool span that dispatched that subagent.